An answer with the right fields can still count as no response in Enterprise Frontier Safeguards (beta). One cause is a byte order mark, which Windows PowerShell 5.1 inserts and which makes the JSON invalid. Other faults that break validity are a size above 256 kB, a duplicated key, content that isn't plain JSON, and encryption other than the bucket's default. Check each of these before uploading your team's findings on a Safety Case, since all of them are validity rules for the response file.